The finance model for a property-maintenance ticketing product includes a line reading "savings from sending simple tickets to a smaller Claude model". The figure assumes that a classifier, which nobody has tested yet, will sort dripping taps from boiler failures correctly.

This design is a difficulty router: a predictor judges each request and sends only the hard ones to the big model. Two conditions govern how it is priced in a Claude cost-reduction search. First, its savings exist only on the full traffic distribution, so the eval that prices it has to use the full traffic frame, with easy and hard tickets in their real mix. Second, the savings are paper-only until the predictor itself has been tested.

The team labels the line as an untested estimate, samples tickets across all traffic, and measures the router with the real predictor making the decisions.